During a config cleanup at a pet adoption site, one line disappeared from the definition of the custom tool that searches available animals. That line said who was permitted to run the tool, and the developer worries that the chatbot has lost access to it.

Access is intact. In the Claude API, the `allowed_callers` array on a tool definition controls who may invoke the tool, and a tool without the property defaults to `"direct"`. That value means the model can call the tool itself in a `tool_use` block. Restoring this line would only restate the default:

```json
"allowed_callers": ["direct"]
```

The property matters when the developer wants a different set of callers. It isn't available on `mcp_toolset`, the wait tool rejects it with a 400 error, and `computer_toolset_20260801` and `browser_toolset_20260801` accept only `["direct"]`.